`description` is an optional body parameter for creating a Managed Agents memory store with the Claude API beta on Amazon Bedrock. It takes free text, up to 1,024 characters, that says what the store contains. Since the agent is shown this text in sessions that attach the store, write it so that it helps the agent.

```json
{
  "name": "User Preferences",
  "description": "Per-user preferences and project context."
}
```